Online invitations, registration, ticketing and check-in are the stages one event platform says it covers, for events ranging from intimate gatherings up to large-scale enterprise programs. Its stated audience is organizers who want simplicity, speed and powerful automation over an event's whole lifecycle. That self-description comes from RSVPify, the event operations platform that has a connector in the Claude marketplace.